# Worked example: two companies check their EDR vendors for Claude Cowork

Two Enterprise plan customers want an endpoint detection and response (EDR) sensor inside the virtual machine (VM) where Claude Cowork runs code on users' computers. The integration is in beta for Team and Enterprise plans.

Both admins begin with the same rule: Claude Desktop will only install a sensor package that carries the signature of an approved EDR vendor's key. Twelve vendors are approved:

- AIR, CrowdStrike, Evoke Security, Kontext
- Neo, Netzilo, Palo Alto Networks, Pluto Security
- SentinelOne, Tanium, Upwind, Zscaler

**The first company uses SentinelOne.** The vendor is approved, so the admin can go ahead. SentinelOne maintains the package. The admin records that the signature will expire within two years, which means deploying a re-signed package from the vendor, and that the signature covers the package file but not any updates the sensor downloads later.

**The second company uses a vendor that isn't among the twelve.** Claude Desktop won't install that vendor's package. The admin asks the vendor to apply to join the integration using Anthropic's form for EDR vendors. Because this company has an Anthropic account team, the admin also lets that team know about the need.

In either case, the choice of security vendor belongs to the company, and the company uses the software under its own agreement with that vendor. In the company's agreement with Anthropic, the EDR software counts as a Third Party Feature, outside Anthropic's Services.